**`BetaClaudeCodeRBACGroupManagedSettingsSummary`**

`BetaClaudeCodeRBACGroupManagedSettingsSummary` is the object type in the `data` array returned by `GET /v1/organizations/claude_code/managed_settings/rbac_groups`, alongside a `next_page` token. Its fields are `type` (always `claude_code_rbac_group_managed_settings_summary`), `rbac_group_id` (prefixed `rbac_group_`), `rbac_group_status`, `created_at` and `updated_at`. It is used by the Claude Code Managed Settings API, in beta for Claude Enterprise organizations only.

```json
{
  "data": [
    {
      "created_at": "2019-12-27T18:11:19.117Z",
      "rbac_group_id": "rbac_group_012rppKaSVsmTo6NqRDXQXNF",
      "rbac_group_status": {
        "type": "active"
      },
      "type": "claude_code_rbac_group_managed_settings_summary",
      "updated_at": "2019-12-27T18:11:19.117Z"
    }
  ],
  "next_page": "next_page"
}
```